Mei runs the monitoring dashboards at a software company. Colleagues say they chatted with Claude all afternoon using the ghost icon, yet her telemetry shows nothing for those conversations. She wonders whether the pipeline is broken, or whether the messages never left their laptops.

Neither is the case. Those were incognito chats in Claude Desktop on third-party platforms (3P), which administrators allow in version 20.10192.0 or later by setting `incognitoChatsEnabled` to `true`. The organization's OpenTelemetry collector gets nothing about incognito chats, so the gap is expected.

The content still travels. The organization's inference provider gets what any chat sends, and a connector gets the calls that Claude makes to it. Hooks in the organization's plugins also receive prompts and tool results. Mei documents this for colleagues: incognito keeps a chat out of history, search, and her collector, while the provider receives it as usual.